**Did someone create this group by hand?**

A group in a Claude Enterprise organization originates either in claude.ai, created manually, or in an external identity provider that syncs it over SCIM (System for Cross-domain Identity Management). The Claude Compliance API records the origin on each group, whose ID starts with `rbac_group_`, in `source_type`: `direct` for manual, `scim` for synced. To learn which roles the group was assigned, take the IDs in its `roles` array and find them in the List Compliance Roles results.